Rafael runs a support desk and wants a monthly report from Zoom Phone: figures on earlier calls, a list of the calls themselves and a way to open any single call. He is counting how many permissions the reporting app must request.

The answer is two. The Zoom plugin's granular scopes reference in the anthropics/knowledge-work-plugins repository names the OAuth scope, or permission string, behind each endpoint. According to it, the Dashboard endpoints "List past call metrics" and "List call logs" share one scope, and "Get call details from call log" uses another:

```
phone:read:list_call_logs:admin
phone:read:list_call_logs:master
phone:read:call_log:admin
phone:read:call_log:master
```

The plural `list_call_logs` scope covers Rafael's metrics and his list of calls. The singular `call_log` scope covers opening one call. Both come in `:admin` and `:master` variants.